Wiz Red Agent is an AI-powered attacker from Wiz. It uses Claude Opus to reason like a human pentester (penetration tester) across production web applications and APIs. According to Anthropic's May 21, 2026 article on its cybersecurity partners, the agent analyzes application logic, chains steps together, and adapts to real-time server responses in order to surface logic-driven flaws that traditional scanners miss.